**Q: When I'm hooked up to the socket in Simple Chat App from anthropics/claude-agent-sdk-demos, how do I tell that I'm connected, and how do earlier messages and the AI's replies reach me?**

Each of those has its own message type, sent from server to client over `ws://localhost:3001/ws`:

```
{ type: "connected" }
{ type: "history", messages: [...] }
{ type: "assistant_message", content: string }
```

The server sends `connected` when the connection is established, and the message has no field besides `type`. Chat history arrives in a `history` message, inside its `messages` array. The AI response comes as `assistant_message`, with the text in the `content` string. The server also sends `tool_use`, `result` and `error` messages about agent activity.